A developer at a freight brokerage runs a nightly job that copies Claude activity records into a data warehouse. One night every call fails, and the developer cannot tell whether the credential is broken or merely lacks permission.

The Claude Compliance API separates those cases by status code. A 401 Unauthorized with `error.type` set to `authentication_error` means the request carried a Compliance Access Key (`sk-ant-api01-...`) or an Admin API key (`sk-ant-admin01-...`) that does not authenticate: it is not recognized, has been deactivated, or has expired. A valid key with the wrong scopes, the permissions attached to a key, gets 403 Forbidden instead.

The job should branch on the status code and `error.type` rather than on message text, which might be reworded. Neither status calls for a plain retry. On a 401, re-enable or replace the key and resend. On a scope 403, create a key carrying the missing scope or use the right key type.